A platform engineer at a logistics company inherits an MCP tunnel and wants to see which certificates are registered on it. An old internal script does this by calling `GET /v1/organizations/tunnels/{tunnel_id}/certificates`, and she wonders whether to keep relying on it.

That path is List Tunnel Certificates, a beta endpoint of Anthropic's Admin API. It answers her question, since its job is to list the certificates registered on one tunnel. It is also deprecated: `/v1/tunnels` on the Claude API supersedes it, and the Admin API endpoint will be removed once a migration window ends. The script is fine for a look today, provided it sends the `mcp-tunnels-2026-05-19` beta header and has the `org:manage_tunnels` scope. For anything that must keep running, she should plan a move to `/v1/tunnels`.